Before launching an agent that tags a stock photo catalog, a backend developer wants to know where the coordinating code that the agent writes will execute, and whether it could read the server's environment variables.

On self-hosted Claude Managed Agents, that code is a dynamic workflow script. Dynamic workflows are a beta feature in which an agent writes a script that starts many agents and combines their results. The script runs inside the server's own process, and it is the only agent-written code that does.

An interpreter keeps the script from reaching files, the network, other programs, environment variables, credentials and other sessions. There is no sandbox around that interpreter, however. The developer's organization should keep the feature on only if it accepts agent-written code running outside a sandbox.